The `bash_code_execution_tool_result` content block in a Claude Messages API response holds the `file_id` of a file that the code execution tool or a skill generated. Read the ID from the response that created the file, then hand it to the Files API. In the Anthropic Python SDK, the download and the write to disk take two lines:

```python
file_content = client.files.download(file_id)

file_content.write_to_file("downloaded_file.txt")
```

Over HTTP, the equivalent request is `GET /v1/files/{file_id}/content`. It works for generated files only; your own uploads return a 400 error.